The product manager of an online language school is planning a Windows classroom app. Students come from several countries, lessons have many voices, and he needs to know whether on-screen captions could cope with that before he puts them on the roadmap.

The partner-built Zoom plugin in Anthropic's knowledge-work-plugins repository covers this in its Windows Video SDK example on live transcription. According to that example, live transcription in the Zoom Video SDK provides real-time captions of speech, and it has four features: automatic speech recognition, support for multiple languages, speaker identification, and translation, which is marked as optional.

For the school, speech recognition produces the caption text, multiple language support suits a mixed class, and speaker identification tells readers who said each line. Translation is an extra that the app may use or leave out.